**I've got a dozen Claude chats about my thesis and they're scattered all over. Is there some way to group them so they draw on the same material? I'm on my university's account.**

Use Projects, a feature included in Claude for Education. With Projects you can create several related conversations, keep them organized together, and have them share a knowledge base. For a thesis, that means your chats about the literature review, the methods and the drafts can be grouped around shared material. Universities can customize features on their sponsored accounts, so contact your IT department if you need the guidelines for your institution.